A Python program built on `asyncio` can await its Claude API requests. The arguments match those of a synchronous call (`max_tokens`, `messages`, `model`), with `await` placed before `client.messages.create` inside a coroutine that `asyncio.run` launches. The class in the Anthropic Python SDK that makes this possible is `AsyncAnthropic`.

```python
import asyncio
from anthropic import AsyncAnthropic

client = AsyncAnthropic()


async def main() -> None:
    message = await client.messages.create(
        model="claude-opus-5-6",
        max_tokens=1024,
        messages=[{"role": "user", "content": "Suggest a title for a travel blog."}],
    )
    print(message.content)


asyncio.run(main())
```